**I want to shelve an environment for a month and bring it back later. Archive sounds like a temporary thing, so I can just unarchive it, yes? And will running sessions die?**

Don't use archive as a pause, because it cannot be undone. In Claude Managed Agents (beta), ArchiveEnvironment puts an environment into its terminal state, and no unarchive operation exists.

```
POST /v1/environments/{environment_id}/archive
anthropic-beta: managed-agents-2026-04-01
```

After this call the environment is read-only. Your existing sessions continue, so work in progress isn't cut off, but new sessions cannot reference the environment. Since you plan to start sessions on it again next month, leave it unarchived. The Python and TypeScript method, for when you retire it for good, is `client.beta.environments.archive`.